Jonas asked Claude Code to run his test suite and now sees only a shortened result. His workaround has been rerunning the tests in a second terminal to read everything.

With fullscreen rendering, a research-preview mode of the Claude Code CLI, he can click the collapsed tool result instead. The tool call and its full output expand together, and a second click collapses them. Only messages that have more to show respond to clicks.

The same click opens two other kinds of line. From v2.1.257, it expands the output of a shell command he ran with `!`, whether an older truncated result or the live progress row while the command is still running. It also expands a dim `Message from @<sender>` line when the sender is a teammate or another agent running in his session.